Pager alerts at a meeting-notes startup fire whenever a retry after a refusal misses its discount, and the on-call engineer can't tell which alerts deserve action.

These retries use fallback credit, a Claude Platform beta in which a refusal's token credits a retry on another model. With `fallback-credit-2026-07-01`, `usage.fallback_credit` gives a `reason`. Four values sort as follows:

| `reason` | What happened | Action |
| --- | --- | --- |
| `temporarily_unavailable` | The token couldn't be checked | Resend the same request within the 5 minutes |
| `expired` | The 5 minutes passed, or a single-use token can't be used | Redemption isn't possible |
| `reprice_unavailable`, `not_enabled` | Served with no credit | Nothing to change |

The last two can appear in both `strict` and `best_effort` redemption modes. Of these four, only `temporarily_unavailable` justifies an automatic resend.